**Design note: reaching Managed Agents memory stores without an SDK**

Memory stores in Claude Managed Agents are workspace-scoped collections of text files (memories) that persist across sessions. Besides the SDKs, two interfaces reach them: raw HTTP and the `ant` command-line tool.

**Raw HTTP.** All routes sit under `/v1/memory_stores`. The feature is in public beta and uses the `agent-memory-2026-07-22` header. A memory store request that also carries `managed-agents-2026-04-01` returns a 400, so send only the first. The routes include:

```
POST   /v1/memory_stores
POST   /v1/memory_stores/{memory_store_id}/archive
GET    /v1/memory_stores/{memory_store_id}/memories
POST   /v1/memory_stores/{memory_store_id}/memories/{memory_id}
GET    /v1/memory_stores/{memory_store_id}/memory_versions
POST   /v1/memory_stores/{memory_store_id}/memory_versions/{version_id}/redact
```

The layout separates memories from memory versions, the immutable snapshots made on each change. Both are nested under the store, and `memory_versions` is where history is read.

**The redact route.** The final path scrubs one historical version and is meant for leaked secrets, PII or user-deletion requests. It wipes the version's `path`, `content`, `content_size_bytes` and `content_sha256`. Nothing else is removed, which keeps the actor and timestamps available for audit. The Python SDK counterpart is:

```python
client.beta.memory_stores.memory_versions.redact(version_id, memory_store_id=store.id)
```

**Listing versions.** The `GET .../memory_versions` listing yields metadata alone by default. Content is included only when the `view` option is `"full"`, written `view="full"` in Python.

**Command line.** For terminal work, the `ant` CLI groups memory store management under `ant beta:memory-stores ...`.